One Java codebase at an architecture-software firm creates sessions for its floor-plan review agent on two self-hosted Claude Managed Agents servers. One server uses `foundry` as its inference provider. The other uses `gateway`, the firm's own model gateway. The developer copied the same session options to both, including the one for async tools.

That option can't be shared. Async tools are available with `anthropic`, `bedrock`, `vertex`, and `foundry`. With `gateway`, or in AWS GovCloud, the field must be left out when a session is created. Its name is `async_tools`, written `asyncTools` in Java and PHP and `AsyncTools` in C# and Go.

The Java code should set `asyncTools` only for the `foundry` server and omit it for the gateway one. Custom tools, MCP tools, and tools run by workers need no such branch, since every provider supports them.